Where an External Storage bucket lives is described separately for each cloud. On AWS, the details are the owning account's 12-digit ID (`account_id`), the `bucket_name` without `s3://`, and the `region`. On Google Cloud, they are the `bucket_name` without `gs://`, the `project_number` of the project holding the bucket, and the `region`. The Anthropic Terraform provider's `anthropic_beta_external_storage` data source nests these under `aws` and `gcp` inside its `provider_config` attribute.